A proposal in a Model Context Protocol (MCP) working group can be accepted without anyone speaking in its favor. Once it has been announced with a clear deadline, saying nothing counts as agreeing, and it passes when the deadline arrives unblocked. Minor items need a window of 5 days or more and significant items need 10 days or more. Stopping the proposal takes a documented objection from a WG Member (working group member) that offers alternatives or clear criteria for resolving the matter. This procedure is called lazy consensus.